A junior developer at a market research firm is filling in the settings for his first Zoom transcription service. He has two questions: what to call the credential variables, and whether each route needs its own code for producing an authorization token.

The Zoom plugin for Claude, in the anthropics/knowledge-work-plugins repository, addresses both in the "Samples Validation" reference of its Scribe skill. Zoom's official scribe-quickstart uses this naming for its credentials:

```
ZOOM_API_KEY
ZOOM_API_SECRET
```

Using the same names keeps his setup aligned with the sample he is reading.

On tokens, the reference finds it practical to keep one `generateJWT()` helper and inject the bearer token per request. A bearer token is the credential that accompanies an API call. He writes the helper once, and each outgoing Zoom Scribe request gets its token from that single function.